Forward slashes are the path separator to use in every file path of an Agent Skill, and this holds even when the author works on Windows. Unix-style paths written this way work across all platforms. Backslash paths in the Windows style cause errors on Unix systems.

| Use | Avoid |
| --- | --- |
| `scripts/helper.py` | `scripts\helper.py` |
| `reference/guide.md` | `reference\guide.md` |